Simple enforcement rules are not enough to sanitize what an AI agent receives, because those inputs are freeform and hard to predict. SQL injection is a different case: its patterns are well defined and the input fields involved are constrained. This difference is why Anthropic's guide "Zero Trust for AI agents" says that input sanitization from traditional technologies does not carry over directly to agents.